Setting up a customer-managed encryption key (CMEK) on Claude Enterprise can affect search for content created that same day. Content added on the day you add your key might be missing from search until it's next updated. The key itself takes effect up to a day after you add it, and chats and project files added or updated after that point are indexed under it.